Claude Tag, the AI agent that the online car retailer Carvana runs inside Slack, does not only react to live alerts. Anthropic's Carvana case study reports that some Carvana teams put Claude Tag on an hourly schedule: it checks pipelines and feature flags, identifies problems, and initiates the appropriate follow-up. The reasoning given is that not every issue needs to interrupt an engineer in real time.